**Reading a Claude Code plugin's load status from the shell**

From your shell, you can see whether Claude Code loaded a plugin or hit an error. The report gives session-only plugins and skills-directory plugins separate sections and marks each entry with `Status: ✔ loaded` or the error that stopped it. The command is `claude plugin list`. Argument order matters when you want an in-development plugin covered: `--plugin-dir` with the plugin's path goes first, and `plugin list` comes after it.

```bash
claude --plugin-dir ./my-first-plugin plugin list
```